**Reference card: Java names for client and environment setup in Claude Managed Agents**

The tables cover the Anthropic Java SDK and the beta Managed Agents API.

| Need | Use |
|---|---|
| Maven group and artifact | `com.anthropic` and `anthropic-java` (example version: 3.24.0) |
| Client class | `com.anthropic.client.okhttp.AnthropicOkHttpClient` |
| Default client construction | `AnthropicOkHttpClient.fromEnv()` |
| Environment creation | `client.beta().environments().create(...)` |

**Credentials.** Any one of three sources lets `fromEnv()` authenticate: an `ANTHROPIC_API_KEY` variable, an `ANTHROPIC_AUTH_TOKEN` variable, or a profile from `ant auth login` (the login command of the Anthropic `ant` CLI). Prefer this for local development and keep keys out of the code.

**Environment types.** Three builders nest inside one another, from outermost to innermost:

| Import | Builder methods | Role |
|---|---|---|
| `com.anthropic.models.beta.environments.EnvironmentCreateParams` | `.name(...)`, `.config(...)` | The argument of the create call |
| `com.anthropic.models.beta.environments.BetaCloudConfigParams` | `.networking(...)` | The cloud configuration given to `.config(...)` |
| `com.anthropic.models.beta.environments.BetaLimitedNetworkParams` | `.allowPackageManagers(...)`, `.allowMcpServers(...)` | The limited network setting given to `.networking(...)` |

Building them from the inside out makes the nesting easy to follow:

```java
var network = BetaLimitedNetworkParams.builder()
    .allowPackageManagers(true)
    .allowMcpServers(true)
    .build();

var config = BetaCloudConfigParams.builder()
    .networking(network)
    .build();

var params = EnvironmentCreateParams.builder()
    .name("my-dev-env")
    .config(config)
    .build();

var environment = client.beta().environments().create(params);
```

With both flags set to `true`, the environment named `my-dev-env` has limited networking in which package managers and MCP servers remain permitted.